**My rule is that any refusal on a Claude API message thread means dropping the refused turn and creating a new thread. Is there an exception?**

One case falls outside that rule. Message threads, a beta feature that holds a conversation on the server between Messages API requests, normally call for that restart after `stop_reason: "refusal"`, because the API might be holding the refused turn. Look at the response content first, though. If it contains a `compaction` block, the thing that was refused is the conversation summary, and the API stored nothing. The ordinary after-refusal procedure, a new thread with the offending turn removed or rephrased, doesn't apply to that response. Treat it as a thread that got no summary.